A catering-quote generator is expanding from the Claude API to Claude Platform on AWS and to Google Cloud. The developer sketches a translation layer to rewrite model names for each destination.

For the latest Claude models, these targets need no rewriting. Claude Platform on AWS takes Claude API model IDs rather than Bedrock-style IDs, so Claude Opus 5.6 is `claude-opus-5-6` there, not `global.anthropic.claude-opus-5-6`. Where the Claude API has an alias for a model, Claude Platform on AWS uses the dateless form.

Both Google offerings, Claude Models on Google Cloud (Google managed) and Claude Models on Google Cloud (Anthropic managed), also use the Claude API IDs for the latest models: `claude-fable-5-2`, `claude-opus-5-6`, `claude-sonnet-5-6` and `claude-haiku-5-5`. The developer drops the layer and passes one ID string to all three.